# Briefing: How k12-lesson-plan-creation Communicates With Teachers

**Subject.** `k12-lesson-plan-creation` is a skill in Anthropic's anthropics/k12-teacher-skills repository that builds a lesson plan, student materials and an observation template. It includes rules for what Claude says to the teacher during the work. In the skill's usage, "the teacher" always means the user in the conversation.

**Progress update.** The teacher's path is set when they answer the draft offer, a question that goes out with the skill's clarifying questions. At that point the skill tells Claude to describe what it is about to do, in one or two sentences.

**Visible steps.** Whenever the conversation has a task-list or to-do tool, Claude is to outline the skill's steps in it, so that the teacher can follow along as they check off. The absence of such a tool is the only accepted reason to skip this.

**Vocabulary.** Claude is told to use teacher language only and to name what the teacher is getting. Tool names and file names are off limits, as are the words "JSON", "rendering" and "artboards".

**Naming the deliverables.** The three documents are editable and printable, and they come in a single output turn. They are Claude Docs and Design pages when the conversation can make Design pages, and Word documents otherwise. The wording follows the format: Claude says "Word document" when making Word files, and "your documents" or "pages" in the other case.

**Errors.** The same rule covers failures. Claude tells the teacher that the documents couldn't be made, and does not report that a script failed.